**Test plan: fixtures for parsing Claude code execution results**

An application that parses responses from the Claude API code execution tool needs a fixture for each result shape. The tool has two sub-tools, `bash_code_execution` and `text_editor_code_execution`.

**Fixture 1: successful command.** In a `bash_code_execution_result`, `return_code` is 0 and `stdout` holds the output. The `content` list has one entry per file that the command left in `$OUTPUT_DIR`, the per-call directory whose top-level files are captured. Assert that the parser collects each `file_id` for retrieval through the Files API.

**Fixture 2: command that ran and failed.** The type is unchanged, but `return_code` is non-zero and `stderr` has the message.

```json
{
  "type": "bash_code_execution_result",
  "stdout": "",
  "stderr": "cat: notes.txt: No such file or directory",
  "return_code": 1,
  "content": []
}
```

**Fixture 3: tool error.** Here the tool result block's `content` has an error type and an `error_code`.

```json
{
  "type": "bash_code_execution_tool_result_error",
  "error_code": "output_file_too_large"
}
```

`output_file_too_large` comes only from bash, when command output exceeds the maximum size. `file_not_found` comes only from the text editor, on a view or edit of a file that doesn't exist. `invalid_tool_input` signals invalid parameters and can come from either.

**Fixtures 4 to 6: editor operations.**

| Result type | Fields to assert |
| --- | --- |
| `text_editor_code_execution_view_result` | `file_type`, `content`, `num_lines`, `start_line`, `total_lines` |
| `text_editor_code_execution_create_result` | `is_file_update` |
| `text_editor_code_execution_str_replace_result` | `old_start`, `old_lines`, `new_start`, `new_lines`, `lines` |

Cover both values of `is_file_update`, which says whether the file already existed, and treat `lines` as a diff.